Repository information became attachable to Claude Code's OpenTelemetry data on September 11, 2026. Release 2.1.269 made it possible for both metrics and events to carry repository attributes under the `vcs.*` prefix, while the `vcs.ref.head.*` attributes on commit events depended on `OTEL_LOG_TOOL_DETAILS`. The environment variable introduced for this repository tagging is `OTEL_METRICS_INCLUDE_REPOSITORY`.